Data retention, for a Claude Console organization that builds with the Claude API, is the topic of how long Anthropic keeps data, and zero data retention falls under it. Data residency is a separate matter that deals with location instead of duration: it sets where inference runs and where the organization's data is stored.